**Someone on another team pinged me: "would caching speed up this one Claude API request?" I was taught that you always run the full optimization process before touching anything. Do I put them through it?**

No. One question or one idea doesn't call for the whole latency procedure, and imposing it, or steering the person off their idea, is a failure mode. Answer what they asked, or try caching first. One request shape is enough to time it, once they've agreed to any billed runs.

Should the time turn out to lie somewhere caching can't reach, show them with a number. A timing says nothing about quality, so the change still has to pass the project's eval, its quality test, before anyone calls it a win.